The `mcp` extra of the Anthropic Python SDK contains the client-side MCP helpers, the functions that convert Model Context Protocol (MCP) tools, prompt messages and resources to Claude API types. This extra requires Python 3.10 or later. Install it with pip:

```bash
pip install "anthropic[mcp]"
```

The helpers are meant for code that manages its own MCP client connection.